"Use Multiple Searches" is a piece of strategy in the slack-search skill, which belongs to the partner-built Slack plugin in the GitHub repository anthropics/knowledge-work-plugins. It tells Claude, "Don't rely on a single search." A complex question is to be broken into smaller searches run in a stated order: the topic comes first, specific people's contributions come second, and searches inside specific channels come third.